**Questions Ruby developers ask before their first Claude Managed Agents call**

*Which gem do I need?*
The Ruby SDK ships as the `anthropic` gem. Run `gem install anthropic`, then put `require "anthropic"` at the top of your file. Managed Agents calls are made through the client's `beta` namespace, for example `client.beta.agents.create`.

*Do I have to pass an API key to the constructor?*
No. When `Anthropic::Client.new` is called with no arguments, it finds credentials in the environment: `ANTHROPIC_API_KEY`, or `ANTHROPIC_AUTH_TOKEN`, or a profile created by signing in with the `ant` CLI command `ant auth login`. Prefer this form for local development, and keep keys out of your source code.

```ruby
require "anthropic"

client = Anthropic::Client.new
```

*When is the `api_key:` argument appropriate?*
Use it only when your code must inject one specific key instead of accepting what the environment provides:

```ruby
client = Anthropic::Client.new(api_key: "your-api-key")
```

The string above is a placeholder. The rule against hardcoding still applies, so the real value should not be typed into the file.

*I signed in with `ant auth login`. Will the client keep that sign-in fresh?*
Through at least version 2.22.0 of the gem, it will not. The Ruby client can use an `ant auth login` profile, but it never renews the sign-in. Check your gem version and do not write code that counts on renewal.

*Why do I keep seeing names that end in an underscore?*
Ruby already defines `Kernel#system` and `Kernel#send`. To avoid shadowing them, the SDK spells its own names `system_:` and `send_(`. Use those two forms throughout Managed Agents code, including when you set an agent's system prompt.